**Checking examples for accidental repetition**

A check for accidental repetition is a step to take before using examples in a Claude prompt on Claude Platform. Read all the example replies together and look for anything that repeats without your intending it, such as a brewing tip in every reply to a coffee review. Take out whatever you don't want copied, since Claude can copy anything the examples have in common.